Old turns in a car-dealership chat widget get their bulky attachments stripped before the history is resent to Claude. A single TypeScript line spreads each message and overwrites its content, and the compiler rejects it after the move to `@anthropic-ai/sdk` 1.0.0.

In the Anthropic TypeScript SDK v1, `MessageParam` is the union `UserMessageParam | AssistantMessageParam | SystemMessageParam`, and the system type accepts fewer kinds of content block than the other two. Code that handles any role must check `role` before it replaces or adds blocks:

```typescript
// Before
const copy: Anthropic.MessageParam = { ...message, content: blocks };

// After
const copy: Anthropic.MessageParam =
  message.role === "system" ? message : { ...message, content: blocks };
```

System messages pass through untouched. A `role` check is likewise required before reading `clear_at` or `output_config`, which in `beta` exist only on the system type.